To read a Microsoft Teams channel from a work or school account, the Microsoft 365 connector for Claude needs `ChannelMessage.Read.All` and uses `teams_list_channel_messages`. Seeing which teams a user is in requires `Team.ReadBasic.All` (`teams_list_teams`), and seeing one team's channels requires `Channel.ReadBasic.All` (`teams_list_channels`). Listing chats depends on `Chat.Read` (`teams_list_chats`). A search across both chats and channels draws on `Chat.Read` together with `ChannelMessage.Read.All`, through `chat_message_search`. None of these tools sends or changes anything.